**Is the Claude Haiku 5.5 model ID the same on every cloud?**

*I use `claude-haiku-5-5` on the Claude API. I figured I could paste that string anywhere, Bedrock included.*

It carries over to most platforms, but Amazon Bedrock uses its own forms. The IDs for Claude Haiku 5.5 are:

| Platform | Model ID |
| :-- | :-- |
| Claude API | `claude-haiku-5-5` |
| Microsoft Foundry | `claude-haiku-5-5` |
| Claude Platform on AWS | `claude-haiku-5-5` |
| Claude Models on Google Cloud (Google managed) | `claude-haiku-5-5` |
| Claude Models on Google Cloud (Anthropic managed) | `claude-haiku-5-5` |
| Amazon Bedrock | `anthropic.claude-haiku-5-5` |
| Amazon Bedrock (bedrock-runtime) | `global.anthropic.claude-haiku-5-5` |

Note that Claude Platform on AWS keeps the plain ID. Only the two Amazon Bedrock entries add a prefix.